A classroom aide sits with a small group during math. One worksheet has an empty box with no caption and a line with tick marks, and she can't tell the children what belongs in either.

The `k12-lesson-differentiation` skill in Anthropic's `anthropics/k12-teacher-skills` repository sets a requirement against both gaps. The skill adapts an existing lesson into below, at and above proficiency-level versions, and its output contract includes an accessibility rule written for pages that get photocopied, where meaning has to live in the words.

Two demands in that rule apply here. Every write-in space must be labeled with what goes in it, so a blank box carries words naming the expected response. Anything drawn rather than written, such as a number line, must state its task in words. On a worksheet that meets the contract, the aide could read what each space and each drawing asks the students to do.